"How much would we save by changing models?" asks a developer at a travel-guide app that regenerates city itineraries each month with Claude Opus 4.8. A run uses 30 million input tokens and 3 million output tokens, and results are needed by the next day.

Runs like this belong in the Message Batches API, which processes Messages requests asynchronously at 50 percent of standard prices. Batch rates, per MTok (million tokens), fall into two groups:

| Models | Batch input | Batch output |
| --- | --- | --- |
| Claude Opus 5.6, Opus 5.5 | $2 | $10 |
| Claude Opus 5, Opus 4.8, Opus 4.7, Opus 4.6, Opus 4.5 | $2.50 | $12.50 |

The monthly run costs $75 + $37.50 = $112.50 on Claude Opus 4.8, and $60 + $30 = $90 on Claude Opus 5.6 (`claude-opus-5-6`) or Claude Opus 5.5.